**Q: How long to add a new language with Reversia?**

Minutes, according to Anthropic's case study on Reversia, the Shopify translation platform. Before the company rebuilt its translation layer on Claude, a new language launch took two to three weeks of manual work.

With Claude, the merchant activates a new language and the entire store is translated automatically. That includes products, collections, metafields (structured data fields in Shopify), URLs, metadata for search engine optimization (SEO) and internal linking. The case study states that no manual verification of links or content completeness is required. Claude Sonnet 4.6 was Reversia's primary translation model when the case study was written.